**Q: We're adding an AI feature built on a supplier we haven't worked with before. Am I right that the product-legal launch review sends the supplier's contract off for its own check?**

Yes. The launch-review skill in the product-legal plugin of Anthropic's claude-for-legal repository includes this in its handoff to AI governance, which applies when an AI component was detected in Step 2 of the review. If a new AI vendor is involved, the skill tells Claude to run:

```
/ai-governance-legal:vendor-ai-review [vendor agreement]
```

The argument is the vendor agreement. That differs from the other commands in the same handoff, such as `/ai-governance-legal:use-case-triage [feature]`, which take the feature. The stated trigger for the vendor review is that the AI vendor is new.